The Meeting SDK Web Client View runbook (RUNBOOK.md) in the Zoom plugin of Anthropic's knowledge-work-plugins repository describes itself as an operational convention that is recommended, and says it is not a required skill file. The entrypoint of the skill is `SKILL.md`. The runbook also warns that SDK and API names can drift by version, and it tells developers to validate current names against the docs or raw-docs before a release.